A volunteer soccer coach has made a trivia game with Claude for the team's end-of-season party and wants the parents to try it. Some of them have never used Claude, and one asks whether she has to buy a subscription first.

The game is a Claude artifact, meaning an app, tool or game that Claude creates from a user's description, and artifacts can be shared so that anyone can view them. There is one condition on the full experience: according to Anthropic's June 25, 2025 announcement, viewers get it by signing in to a Claude account. That account can be on any plan, so no particular tier is required. The coach can tell the parents that everyone is able to view the game and that signing in to a Claude account gives them the full experience.